Marcus automates setup for a large engineering department. His nightly job gathers every add-on that any team has requested and pushes the combined list to one Claude Tag Bundle, the object that holds the Plugins loaded in the sessions that can use it. The list has been growing, and one night the job fails with HTTP 400.

The job calls Update Bundle Plugins (`POST /v1/organizations/claude_tag/bundles/{bundle_id}/plugins`), a beta method of the Claude API. When an update adds an entry, `plugin_ids` may contain at most 200 distinct entries. An update that adds an entry and would leave the list over that limit returns status 400 with `plugin_limit_exceeded` in `error.details.error_code`.

To fix it, Marcus has the job count distinct entries before sending and trim the list to 200 or fewer whenever it introduces a Plugin the Bundle does not yet hold.